When `/chrome` in Claude Code reports `Claude in Chrome is disabled by your organization's policy`, launching with `--chrome` may not help, nor may an Owner's switch in **Organization settings > Claude in Chrome**. Neither one overrides the restriction that produces this message for organizations with Zero Data Retention (ZDR) enabled for Claude Code. You can still use the Claude in Chrome extension outside Claude Code if your organization permits that, but under ZDR it isn't available inside Claude Code.